How much does the form of a change matter on a roughly 100,000-token cached conversation that includes the model's first reply and its thinking? On Claude Opus 5.5, Claude Sonnet 5.5, and Claude Fable 5.1, Anthropic measured top-level effort changes on the Messages API at 20 to 40 times the in-message price, up to $1.02 USD. System prompt edits ran about 25 to 50 times, up to $1.26 USD. The cheaper forms, capped at $0.026 USD in the test, were mid-conversation system messages and the beta per-message effort.